Name the reader first, open with the answer or the next action, use plain words in an amount that fits the need, and drop jargon and padding. These are the writing rules that Dazzer, a shared-memory plugin in the Claude plugin marketplace, gives for output meant for a particular reader. Among the plugin's skills, which hold Dazzer's rules for using its memory, they appear under the name talking-with-the-person.